A fitness-coaching startup is rewriting its Python backend in Go, with a TypeScript edge service alongside. The old code allowed five automatic re-sends when quick Claude requests were throttled, and the developers cannot find the same option name in the new languages. Each Anthropic SDK retries `429` errors from fast mode (`speed: "fast"`) up to two times by default, and each spells the setting its own way:

| SDK language | Setting |
| --- | --- |
| Python | `max_retries` |
| TypeScript, PHP | `maxRetries` |
| Java | `.maxRetries()` |
| C# | `MaxRetries` |
| Go | `option.WithMaxRetries()` |
| Rust | `.max_retries()` |

The Python original looked like this:

```python
client.with_options(max_retries=5).messages.create(
    model="claude-opus-5-5",
    max_tokens=1024,
    speed="fast",
    messages=[{"role": "user", "content": "Plan a rest-day stretch"}],
)
```

The Go port therefore uses `option.WithMaxRetries()`, and the TypeScript service uses `maxRetries`. A value of `0` also turns off retries for other transient errors.